If domains added in your user, project, or local settings don't take effect in the Claude Code sandbox, your organization may have set `sandbox.network.allowManagedDomainsOnly`, which leaves managed settings as the only place the allowlist is read from. Without that lock, user, project, local, and managed files are all valid locations, although limits apply to what the project and local files contribute. These scope rules belong to the `sandbox.network.allowedDomains` key.